Cart, checkout and presentation are not flows in the anthropics/commerce-agents reference. A flow is a capability added to an agent by copying a skill, whereas these tools are carried by every agent, and their rules sit in the static prompt and the tool descriptions. The layer table that lays this out is in the commerce-architecture skill. For that reason, the commerce-builder command `/add-commerce-flow` treats "add cart" or "add UI" as a request to check the base tools and pin their behaviors in eval cases.